Hard-coded folder guesses litter the code of a wine shop's pairing agent, which keeps long-term notes on customer tastes. The developer wants the true on-disk location of those notes from the platform.

With self-hosted sandboxes in Claude Managed Agents (beta on the Claude API and Claude Platform on AWS), every memory store attached to a session gets a local copy in its own directory, shaped as `/mnt/memory/<store>/`. The API reports the full path on the session's memory store resource, for example `/mnt/memory/user-preferences/`.

The field's name varies with the SDK language:

| Language | Field |
| --- | --- |
| Java, PHP | `mountPath` |
| C#, Go | `MountPath` |
| Otherwise | `mount_path` |

Reading that field replaces the guesswork. The directory exists once a worker has claimed the session, and it is removed when the worker finishes with the session or is stopped gracefully.